A freelance wedding photographer named Tobias wants to decide whether to keep taking small portrait jobs, but he isn't sure how to ask an AI for help with his numbers. A request to Claude for a finance dashboard has three parts.

First, he describes the business and the metrics that matter to him: he shoots weddings and portraits, and he cares about income per month and income per client. Second, he provides his invoice data, which can be incomplete or messy. Third, he asks for a dashboard that helps him make smarter business decisions.

His prompt might read: "I'm a freelance photographer. I'm uploading this year's invoices. Build a dashboard showing total income, monthly income and my top-paying clients so I can decide which work to pursue." With that description, Claude can apply the spreadsheet features that suit his situation.